Design note: scoping an AI security server for Claude Enterprise Inference hooks

An Inference hooks integration for a Claude Enterprise organization needs an AI security server, the HTTPS endpoint that Anthropic calls to obtain an allow or deny verdict. A team building one should plan three pieces of work.

**Schemas.** The server has to read the request schema and reply in the verdict schema. Every check is a round trip in which data goes to the server and a verdict returns, so both directions need an implementation.

**Signature verification.** Requests are signed with the organization's signing secret, and the server verifies those signatures. Rotating the secret is an immediate cutover, and no request is ever signed with both secrets. Requests signed with the previous secret can still arrive briefly afterward, so the design should cover that switchover.

**Operational semantics.** The server also has to account for how Inference hooks behave in operation. Sustained webhook failures attributable to the server trip a circuit breaker, which stops enforcement. Starting 3 minutes after a trip, and only while the Inference hooks settings are unchanged since the trip, Anthropic sends a background test request at most about once per minute. A valid verdict, allow or deny, resets the breaker. The test request is a prompt, so even a server built only for files must answer it.

Hosting is a separate prerequisite. The endpoint needs an `https://` URL on port 443, on a publicly routable host, reachable without redirects. Reverse-tunnel hosts such as ngrok are not supported because Anthropic's network policy blocks them.